Token counts and size limits carry over when an application moves between Fable versions, since the tokenizer, the 1M context, the 128K output ceiling and the 512-token cache minimum stay constant. The request rules hold steady too: no prefilled responses, no sampling parameters, and thinking that cannot be turned off. Response handling has to allow for a `refusal` stop reason each time. These shared traits span Claude Fable 5, Claude Fable 5.1 and Claude Fable 5.2, the last of which runs at `high` effort unless told otherwise.